Cheap proofs should come ahead of expensive ones, so a freshly compiled port is first asked to do very little: hello world, followed by the smallest end-to-end command the binary can handle. In the Claude Code Migration Kit this is Step 5, "Run it," which sits between the compile step (Step 4) and behavior matching (Step 6).